Sett put significant effort into evaluation systems while implementing Claude, as Anthropic's case study describes. Making a playable ad, an interactive mini-game for acquiring mobile game users, is a complex creative task, so Sett split it into component sub-evaluations. Each one let the company measure performance at a particular stage of the work.